`claude-fable-5-2-fast` is the model ID for Claude Fable 5.2 fast mode in Microsoft Foundry, for deployments hosted on Anthropic. Send requests to a `claude-fable-5-2-fast` deployment and leave the `speed` setting out. Google Cloud works differently. On Claude Models on Google Cloud, both the Anthropic managed and the Google managed offerings support fast mode for Claude Fable 5.2 through `speed: "fast"`. Google Cloud sets the prices on the Google managed offering.